Real-time web search and extraction for AI agents is available to Claude users through a connector in the Claude marketplace on claude.com. That connector is Nimble. A person who wants to use it goes to the Nimble listing page, at https://claude.com/marketplace/plugins/nimble-connector, and adds it to Claude from there.